**Claude keeps waiting although the outcome was sent**

One symptom in an async tools loop leaves no error to search for. Your application delivered a build's outcome and the Claude Messages API accepted the request, yet the model (for example `claude-opus-5-6`) tells the user about some text in a server tool's or MCP connector's output and then waits. Check which response the outcome accompanied. A late result sent along with a response whose `stop_reason` is `pause_turn` might be read this way, so it should follow the next response that isn't paused.